**The prefix check and the harness patterns it rejects**

The prefix check is the Claude API's test that everything ahead of a replayed thinking block is unchanged. Three patterns found in agent harnesses, the code that runs the conversation loop, fail it on Claude Fable 5.1:

1. Injecting a per-turn reminder and later removing it.
2. Summarizing older turns in place.
3. Changing the system prompt mid-session.

All three carry a second penalty. The prompt cache is invalidated starting at the changed point and for everything after it.